An administrator at an architecture firm edited the address of a connected document tool in Claude. She now wants to check whether the login service she approved earlier is still the approved one.

The Compliance API (`GET /v1/compliance/activities`) answers through the `mcp_server_managed_auth_updated` activity, which records changes to an MCP server's enterprise managed authorization (auto-connect) settings. Its `authorization_server_issuer` field is the issuer identifier of the authorization server an administrator has confirmed, after the change. It is used with Claude-issued auth (`managed_auth_mode` "claude"), where identity assertions for the server are issued only to that authorization server.

Her latest activity shows null, meaning none is confirmed. With Claude-issued auth that happens, for example, after the server's URL changes, and it lasts until an administrator confirms one again. In other modes the field is always null.